A saved API key that Claude ignores during Claude Science (beta) work can come down to two settings. First, if the site is among your allowed websites, remove it from that list. Second, confirm in **Settings > Capabilities** that the toggle named **Allow plugin-listed web requests** is switched on. Team and Enterprise members depend on an Owner here, because both settings are under the Owner's control on those plans.